The Claude bash tool handles file operations through ordinary shell commands that the developer's application executes at Claude's request. Three common patterns are:

```bash
tar -czf backup.tar.gz ./data
find . -name "*.py" | xargs grep "pattern"
wc -l *.csv && ls -lh *.csv
```

In order, these archive the `./data` directory as a backup, search Python files for a pattern, and summarize CSV data files by line count and size listing.